`multiagent` is the block of an agent's configuration where Claude Managed Agents enables an advisor, a model consulted for strategic guidance. The entry has this shape, with the advisor model in place of the dots:

```
"advisor": {"type": "enabled", "model": ...}
```

Once it is set, the primary thread of the session can consult that model in the middle of a turn. The advisor is part of the agent here, so no tool definition is written for it. The feature is in beta.